Sonnet 3.5 was a turning point for Vambe, which had built its product vision around function calling: AI agents that execute actions and do not just respond to messages. Co-founder Diego Chahuán said that from the first moment the team tried it, "it felt like discovering fire." The team could then chain multiple API calls, handle edge cases it had written off as impossible, and trust the AI to process payments or book appointments without human verification at every step. At the time of the case study, Vambe's developers were using Claude Opus 4.5 and Claude Code.